**Q: I assumed I had to choose between prompt caching and batching on the Claude API. If I move my jobs to batches, do I lose the caching savings?**

You keep them. Prompt caching still applies to requests inside a Batch API batch, so the two discounts stack.

They save money in different ways. Prompt caching reuses tokens instead of reprocessing them. The Batch API changes how requests are delivered: you submit a set of requests for asynchronous processing within 24 hours, and every token in them bills at 50% off.

A batch of claim triage requests can therefore benefit from caching and from the batch rate at once. The conditions of batching still hold: the work has to tolerate asynchronous delivery, and each request is single-shot, with no tool loop in the middle of the batch.